When a Claude API call made through the Anthropic CLI (`ant`) fails, the error response can be formatted and filtered with its own pair of flags. To choose how the error prints, use `--format-error`, the counterpart of `--format`. To extract part of it with a GJSON path, use `--transform-error`, the counterpart of `--transform`. If the extracted part is a string and you want it unquoted, add `-r`, which covers this case starting with `ant` 2.7.0.